**TRES Finance ASSETS reports**

ASSETS is one `entitiesType` in the TRES Finance report catalog kept by the tres-report-create skill for Claude Code. Its reports and `exportFormat` values are Asset Balances (RAW_BALANCES), Asset Balances V2 (RAW_BALANCES_V2), Asset Balances - Archives (ARCHIVED_BALANCES), Balance Trends (BALANCE_TRENDS), Wallet Balances (INTERNAL_ACCOUNTS_BALANCES), Cost Basis Stack Per Asset (COST_BASIS_STACK_PER_ASSET), Asset Fiat Values (DAILY_ASSET_PRICING) and Revaluation Report (REEVALUATION). Asset Balances - Archives needs special handling, since it requires an existing commit snapshot for the target date.